**A refused request ended up answered by our fallback model, but it was billed at full price. Our logs show two 400s first. Is that a billing bug?**

That matches the expected result if the third attempt carried no token. Fallback credit (Claude Platform beta, header `fallback-credit-2026-07-01`) charges cache read prices only when the retry on another model sends the refusal's credit token. The recovery sequence tries the token twice, first continuing the partial response and then resending the original request. After two 400 errors, the final step resends the original request with no token. It gives up the credit and goes through at the normal price so that the user still gets an answer. That step should be skipped when server tools have run, because it would run them again.